Marco is writing a cheat sheet of commands his teammates can type when working with the Zoom plugin for Claude, a partner-built plugin in Anthropic's knowledge-work-plugins repository. He opens the file for the plan-zoom-integration skill, which creates a build plan for a Zoom integration or app, and finds a usage line:

```text
/plan-zoom-integration $ARGUMENTS
```

The frontmatter, the settings block at the top of the skill file, holds two relevant lines:

```yaml
argument-hint: "<what you want to build>"
user-invocable: false
```

The argument hint says the input is a description of what the person wants to build. The second line matters for Marco's list: although the skill documents a slash-style usage, its frontmatter sets `user-invocable` to `false`. He records both details so the usage line isn't read without that setting.